A `removed` block and an `import` block together move a workspace from `anthropic_workspace` to `anthropic_beta_workspace` in the Anthropic Terraform provider. The `removed` block is written for the old address and contains this setting:

```hcl
lifecycle { destroy = false }
```

The `import` block is written for the new address. Versions before Terraform 1.7 use commands instead: `terraform state rm` on the old address and `terraform import` on the new one.